**Q: When CI is broken at Anthropic, how do engineers outside the CI team find out whether to hold off on merging?**

They read the reports from ci-weather, an agent that Anthropic's Continuous Integration team created to communicate the full picture across multiple incidents. As Sachin Malhotra described it on August 18, 2026, ci-weather compiles information from each incident Slack channel, build metrics, merge queue stats and deploy lag. It then posts a newsroom-style report to one public channel that anyone in the company can read. Engineers can check that channel instead of pinging the CI team when deciding whether to hold their merges or asking what's wrong with CI.